**Q: Paused the regulatory-legal interview yesterday. Will I have to answer everything again?**

Only if you choose to start over. When you re-run `/regulatory-legal:cold-start-interview` in Anthropic's regulatory-legal plugin (claude-for-legal repository) and it finds a paused configuration, the skill has Claude greet you with: "Welcome back. You paused at [section]. Your earlier answers are saved. Pick up where we left off, or start over?"

That greeting names the part of the interview where you stopped and lets you choose between resuming there and beginning again. The skill explicitly tells Claude not to re-ask questions you have already answered.